**How to keep written guidance that agents can work from**

Four companies in Anthropic's Claude Code guide for startups (Michael Segner, August 2026) describe practices that a team can follow in sequence.

**Step 1: Put setup instructions in a file that Claude maintains.** At Emergent, according to co-founder and CEO Mukund Jha, a new hire's first day involves pointing Claude at the right markdown file, which bootstraps the whole dev setup. When Claude hits a broken or outdated item during onboarding, it updates the file.

**Step 2: Write down the invariants.** Zingage's Victor Hunt said that early full autonomy for Claude (he named no model version) produced plausible code fast, but the code drifted from the architecture in ways that looked right and were not. Zingage then recorded how it frames problems, what must always be true, and how to prove something works instead of trusting a confident answer. Hunt described the result as "567 lines of how this team thinks."

**Step 3: Invest in the surrounding structure.** Dan Shiebler, co-founder of Artemis Security, credited deep investment in testing infrastructure, codebase organization and team knowledge systems for letting agents ship end to end. He said the company's increased deployment speed works only because of that investment, and that the right structure makes every contribution compound.

**Step 4: Version the instructions and revise them from expert corrections.** At the medical coding company Cainex, Uriah Israel said, auditors comment on both an agent's codes and its reasoning in an internal app. Claude Code reads those predictions, corrections and comments from the database, uses each correction's tag (diagnosis, procedure or another category) to find the governing guidance, and revises it or adds guidance for a genuinely new case. Each change is tested against the records that failed, under the rule "fix the principle, not the example."